Moving from Pro, Max, or Ultra, the plans that include Claude's custom iPhone and iPad widgets in beta, to a plan that lacks them affects both the widget and its scheduled task. On a plan that supports scheduled tasks, go to Scheduled and delete the task. On a plan that doesn't, the task stays saved and does not run. The widget itself changes when you next open the Claude app, and it then reads "This widget isn't available for this account."